An event planner set several travel alerts last month and has lost track of them. One conference was cancelled, her budget for another trip went up, and her business partner keeps asking for the details of a third.

The SlickTrip plugin for Claude lets her sort this out. A user can ask at any time what SlickTrip is tracking, change an alert's price bar or its channel, stop an alert, or share a trip as a link. SlickTrip's notices arrive by email or text.

She first asks what she is tracking. She then stops the alert for the cancelled conference, changes the price bar on the trip with the larger budget, and shares the third trip as a link that she can pass to her partner.